**`view_range` and `insert_line` depend on numbered output**

`view_range` and `insert_line` are parameters of Claude's text editor tool (`str_replace_based_edit_tool`, Claude Messages API) that address a file by line number. The first examines a specific section of a file, and the second adds content at a precise location. Successful use of either one rests on the application prepending line numbers to the file text in its `view` results:

```text
1: def is_prime(n):
2:     """Check if a number is prime."""
```

The prefixes are not required, but they are essential for these two parameters.